**Help desk thread: three teams, three refused bucket registrations**

The internal platform desk collected these exchanges about customer-owned storage, part of Enterprise Frontier Safeguards (EFS, in beta). Each team was registering a bucket through the Claude Admin API, which creates an External Storage, Anthropic's record of the bucket.

**Data team (Java):** Two of us registered the same bucket an hour apart. The second call was refused.

**Desk:** Anthropic accepts one registration of a bucket and turns down another one for the same bucket. List your organization's records with `GET /v1/organizations/external_storage` and pick out the entry that your colleague made.

**Subsidiary A (PHP):** The endpoint answers us, so we have access. Why does the response send us to our Anthropic account team?

**Desk:** An organization can be able to make these requests and still lack Anthropic's approval to use customer-owned storage. In that state registration fails with exactly the message you saw, so contact the account team.

**Subsidiary B (Rust):** Our log line shows the error's text, but no reason appears in it.

**Desk:** The Rust SDK is the exception here. Its error text doesn't hold the response body, so call `error_code()` on the API error. The Go, Java, PHP and Ruby SDKs put the whole body in the error's text, where `error.details.error_code` can be read.

**Subsidiary B:** Now we get `organization_not_eligible`.

**Desk:** That code means customer-owned storage isn't available to your organization.